**Decision guide: what does this change require in Keycloak?**

When Keycloak accepts workload authorization grants from a self-hosted Claude Managed Agents deployment, the work has two rhythms. Realm setup happens once, while the scope and agent steps recur for every addition. Whichever path applies, Keycloak defaults that the steps don't mention stay as they are.

**Is it another MCP server or another deployment?** Create a new realm. Keycloak does not verify `resource`, so a realm is limited to one deployment's agents and one MCP server with one tenant. Sharing is unsafe because a token obtained by one MCP server could be accepted by another. Ask the deployment's operator to list only that server's full URL for the realm, and to place no other server under its path.

**Does the MCP server introspect tokens?** If so, add a separate client that has **Client authentication** on and **Standard Token Exchange** off. Every client scope then needs a second **Audience** mapper that puts this client in **Included Client Audience**. Otherwise, skip the client.

**Is it a new scope on the same server?** Stay in the realm and run the scope steps. For a scope introduced after the first setup, also give its role to the users that its agents already have, and finish with the role removal test, which checks that a call fails once the needed role is taken away. During the first setup this assignment step is skipped.

**Is it a new agent or subagent?** Run the agent steps, once the operator has set up their server. Before that point, the deployment may refuse to save an agent naming the MCP server. Agents that already exist are added using the IDs and scopes that the operator provides.